In his home workshop, a hobbyist forwards a port on his router to a media server on his desktop, and he also runs sandboxed build scripts on that desktop. He assumes any address that leads back to his machine is off limits to those scripts. That is only partly true in Anthropic Sandbox Runtime (srt). Its resolved-address check, which refuses allowed hostnames that resolve to denied addresses, covers addresses currently assigned to the host's own interfaces. It does not automatically cover addresses that reach the host without being assigned to it: a router port-forward like his, a cloud instance's 1:1-NAT public address, or a container or VM host-gateway alias. To keep allowed hostnames from resolving to such an address, he adds it to `network.deniedResolvedAddresses` in his srt settings.